Chats, files, and projects retrieved through the Compliance API are claude.ai chats, files, and projects. Together with project attachments and sessions, they come from the content endpoints, which are limited to Claude Enterprise data. Information about organizations, users, roles, and groups spans more: if the key covers the parent organization, results include each linked organization, whether it is a claude.ai organization or a Claude Console organization. The endpoints that return this information are the directory endpoints.